**Worked example: "just run payroll" without Gusto**

Suppose an owner who keeps the books in QuickBooks and has no Gusto connection tells Claude to "just run payroll." This is what the plan-payroll skill in Anthropic's Small Business plugin directs at each point.

The request does not remove Step 1. The skill has Claude invoke cash-flow-snapshot anyway, on the reasoning that the cash check takes thirty seconds and is why the chain exists. Assume the forecast shows a gap and the owner says "see what we can collect." In Step 2, invoice-chase drafts reminders for overdue invoices, and they stay drafts until the owner approves sending.

Step 3 invokes payroll-prep, which uses the forecast that Step 1 already produced. A second forecast is not computed, so only one set of cash numbers exists. Before concluding that this owner has no payroll source, Claude is told to check for QuickBooks Payroll, which a business on QuickBooks often has even without Gusto. On QuickBooks Payroll, or with no payroll connector at all, the result is a validated run sheet that the owner keys in. The skill counts the run sheet as a designed path, so a missing connector blocks nothing.

If the owner then says to go ahead and submit, the skill tells Claude not to. Submission belongs to the owner even on a direct request.

The session closes with the Step 4 recap. Under the default output preference, and also under "best for skill," it is an HTML page in the house style that leads with the cash verdict as a stat tile, lists reminders and projected collections in tabular-nums, marks projected cash as projected, and puts a pill on any flag still open beside the run's totals.